**`MergedCell` in openpyxl**

`MergedCell` is the type openpyxl gives to every cell in a merged range other than the top-left one. Its `.value` is read-only. Anthropic's xlsx skill, which guides Claude in creating and editing spreadsheets, lists this among its openpyxl gotchas and states the rule that follows: when a range is merged, write to the top-left anchor cell only.